**Zoom Phone granular scopes: how the names are built**

The Zoom plugin for Claude, kept under `partner-built/zoom-plugin` in the anthropics/knowledge-work-plugins repository, includes a reference file at `skills/oauth/references/granular-scopes.md`. The file pairs Zoom API endpoints with their granular OAuth scopes, the permission strings tied to individual API operations, and it credits Zoom's page at developers.zoom.us/docs/integrations/oauth-scopes-granular/ as its origin.

For the Monitoring Groups and Outbound Calling endpoints of Zoom Phone, every scope has four parts separated by colons:

```
phone:<action>:<resource>:<admin|master>
```

The action is one of read, write, update or delete. Each endpoint in these two groups appears once with an `:admin` scope and once with a `:master` scope, and none of them is listed with a scope that lacks the suffix.

Monitoring groups show the pattern plainly. Creating a group takes `phone:write:monitoring_group:admin`, changing one takes `phone:update:monitoring_group:admin`, and deleting one takes `phone:delete:monitoring_group:admin`, with a `:master` version of each. Reads split by resource name: fetching a single group by ID uses `phone:read:monitoring_group`, whereas retrieving the list of groups on an account uses `phone:read:list_monitoring_groups`, again ending in `:admin` or `:master`.

In Outbound Calling, the resource part identifies the level at which a rule applies. There are four levels. The site level uses `site_outbound_calling_rule`, the user level uses `user_outbound_calling_rule`, and the common area level uses `common_area_outbound_calling_rule`. The account level has no level prefix: it uses `outbound_calling_rule`, and its reads use `list_outbound_calling_rules`.